`/commercial-legal:review`, a skill in Anthropic's Commercial Counsel plugin, decides which review skill an agreement needs by reading its titles first. Before the body, Claude is told to extract the main agreement title, such as "Master Services Agreement", and every exhibit, schedule, addendum and attachment title, such as "Exhibit A — Data Processing Addendum". The skill cautions against depending on body keywords alone: "a 40-page MSA with "confidential" throughout is not an NDA."